Being among the first to try Anthropic's newest Claude models, features and products is a benefit that comes with a Claude Max subscription, where it is called priority access. An individual comparing Max with the Pro plan can weigh this early availability alongside the larger usage allowance, since Max subscribers receive both as part of the plan.